**Agent Proxy in Claude Tag**

Agent Proxy is the network layer that sits between a Claude Tag session sandbox and any external host. Claude Tag runs Claude's Slack channel work in sandboxes, and in an Anthropic-hosted environment, requests leave the sandbox through Agent Proxy on their way to your systems. Two kinds of traffic take another route: GitHub API requests and git operations go through a separate GitHub proxy instead of Agent Proxy.